Read access to all vaults is the requirement for one job ahead of a rollback in self-hosted Claude Managed Agents. The job is saving the API's record of every active `wag` credential, and those credentials, used for workload authorization grants (beta), are stored in vaults. Pick a caller that meets the requirement, such as one holding the `admin` role.